**What keeps the shell alive while Claude is being called again?**

After an application sends command output to the Claude API and waits for the next reply, something has to keep the shell running. That something is the application itself. The API is stateless, and requests carry no shell session data in either direction. One bash process therefore lives in the developer's program across tool calls, and that program picks the moment to launch it, sets its lifespan and handles restarts. This is the ownership model of the bash tool, whose current version is `bash_20250124`.